**Q: My team likes having Claude build files and run code for us in Claude Enterprise. Is that inside our BAA, or do we need to avoid it?**

File creation and code execution in Claude Enterprise are covered as Eligible Services under versions of Anthropic's Business Associate Agreement (BAA) accepted after December 2, 2025. As with other Claude Enterprise features, your Primary Owner must first have activated HIPAA compliance under "Data and privacy" in organization settings and accepted the BAA.

The coverage has an exclusion: network access and use of external websites are not part of it. Creating a file or running code is covered, while any part of that work that uses network access or an external website falls outside the BAA.